**Q: The little squares in my Claude Desktop status line turn into "?" or "�" on Windows. How do I fix that?**

The script has to print UTF-8. Claude Desktop on third-party (3P) reads the status line program's output as UTF-8 before showing it above the message box, and otherwise characters outside ASCII can show as "�" or "?". The fix depends on the script type.

In a `.ps1` script, set UTF-8 output in the first statement and save the file as UTF-8 with BOM:

```powershell
[Console]::OutputEncoding = New-Object Text.UTF8Encoding $false
```

In a `.cmd` or `.bat` script, put `chcp 65001 >nul` right after `@echo off` and save the file as UTF-8 without BOM:

```bat
@echo off
chcp 65001 >nul
```

The two types use opposite BOM settings, so check how your editor saves each file.